A market research agent built on the Claude API uses server tools, which are tools that run on the server side, while it prepares reports. Its developer wrote a blunt recovery loop: whenever a retry fails, send everything again. Reviewing that loop, she asks what happens to tool work that was already done if the API turns down the credit token attached to a retry.

Her concern matches a known pitfall. When an application recovers from a rejected fallback credit retry, meaning a retry after a refusal whose credit token the API rejects, it risks running server tools twice. The Claude Platform recovery pattern is to step down through simpler retries, and it is meant to recover without that duplication. She should replace the resend-everything loop with a step-down sequence and check that no step runs the agent's server tools a second time.